**One site list for two ways of browsing**

At a publishing house, some editors let Claude use their own browser through the Claude in Chrome extension, while others use the built-in browser in Claude Desktop on third-party (3P). Amara, who manages the app from the Enterprise Admin Console, must block a site today and expects to edit two lists and ask everyone to restart.

One change covers both. In **Organization settings** on claude.ai, she opens the **Capabilities** page in the **Desktop 3P** section. Under **Browser site permissions**, she clicks **Manage site permissions**. That dialog lets her choose whether Claude can act on every site except the ones she blocks, or only on the sites she allows, and she adds those sites in the same dialog.

These are the same site permissions that Claude in Chrome uses, and changes to them apply without a restart.